An engineering lead is splitting one sprawling agent prompt into smaller instruction files and wonders how the pieces can refer to each other, and whether a demand forecast must run for every restock question.

The reorder-policy skill in Anthropic's StockPilot workshop, an example inventory agent from Code with Claude 2026, relies on three sibling skills. The value `lead_time_days`, the days a supplier needs to deliver, comes from the supplier chosen through the supplier-selection skill. Escalations to people are written with the notify-templates skill. The forecasting skill supplies `forecast_qty`, `confidence` and `flags`, but the policy asks for those **only if** the task looks forward more than 14 days or mentions a promo or season. A plain question about restocking today therefore needs no forecast, while a question about a promotion, or about stock three weeks ahead, calls for one.